**What should I log when all traffic shares one EFS profile?**

*Designing our logging. Every request carries the same `anthropic-user-profile-id` value under our whole-application EFS setup. Anything I should record on my side?*

Yes: record the ID that you use for the customer together with each message ID. On Claude Platform, when one user profile covers your whole application for Enterprise Frontier Safeguards (EFS), that profile doesn't tell your customers apart. A request made for one customer and a request made for another carry an identical profile ID. Your own log entry, pairing your customer ID with the message ID, is what ties a given message to a given customer.